**Prefix reference: `transcripts/` through `review-responses/`**

`transcripts/`, `review-cases/`, `review-summaries/`, `review-notices/`, and `review-responses/` divide up Transcript and Safety Case data in a customer-owned bucket for Enterprise Frontier Safeguards (EFS, beta) on Claude Platform.

- `transcripts/`: Transcripts, written by Anthropic.
- `review-cases/`, `review-summaries/`, `review-notices/`: Safety Case files, written by Anthropic.
- `review-responses/`: responses, written by your team.

No Anthropic role is able to write, change, or delete what your team puts in the last one.